Finding out whether the Content-Security-Policy (CSP) is blocking something in an MCP app widget means reading the CSP violation messages, and those are logged for the iframe that holds the widget. For that reason the `build-mcp-app` skill in Anthropic's `mcp-server-dev` plugin advises, when in doubt, skipping the main app's console and opening the devtools console that belongs to the iframe itself.